Turning on **Validate tool calls** in Inference hooks (Claude Enterprise) sends `tool_call` events to the organization's AI security server, but an event might omit calls to some of claude.ai's own tools. Examples are tools that:

- list, search for or suggest connectors, plugins or skills
- suggest starting research or turning on web search
- search for other tools
- switch to a larger model
- end the chat
- give Claude the user's local time
- read the user's past chats and saved memory

The conversation's next `prompt` event, if there is one, includes these calls and their results.